Adding work emails for people, or industry, headcount, revenue, and funding details for companies, is called enrichment in Apollo's B2B sales platform. Three tools available to Claude have "enrich" in their names: `apollo_enrich_person`, `apollo_bulk_enrich_people`, and `apollo_enrich_organization`. All three appear in the tool list of the Apollo.io connector in the Claude marketplace.